# Configuration review: a Claude Code VS Code setup with a process wrapper

A developer submits this setup of the Claude Code extension for VS Code for review:

- `claudeCode.claudeProcessWrapper` is configured.
- The Attach Open File setting is off.
- Sessions run on Amazon Bedrock.

The developer expects Claude to list open tabs, read terminal commands, and resume planning conversations in plan mode, the permission mode labeled **Plan**.

**Comment 1: terminal and tab access.** Two items block it independently. Access to terminal commands and open tabs is unavailable whenever the `claudeProcessWrapper` extension setting is set. It is also unavailable on Amazon Bedrock and in other sessions that skip feature flags, a cause to check with a third-party provider or with telemetry off. Removing the wrapper alone would leave the Bedrock limit in place.

**Comment 2: tabs.** Attach Open File is a third obstacle. Claude is unable to list tabs while that setting is off.

**Comment 3: plan mode on resume.** Starting with Claude Code v2.1.246, a conversation that ended in plan mode resumes in plan mode. The wrapper narrows this rule: restoration happens only if the switch to plan mode was made in extension version 2.1.335 or later. The same condition applies when a deny rule removes the `ExitPlanMode` tool, when `permissions.denyInsteadOfPrompting` is on, and when the extension picks the starting mode from `claudeCode.initialPermissionMode` or from the mode selected in an earlier conversation.

**Recommendation.** Check the permission mode after resuming. If it isn't **Plan** and planning should continue, switch to **Plan** before sending anything.